**I assumed `forceRemoveDeletedPlugins` wipes a removed plugin from every project on a machine at once, managed installs included. Right?**

No, its reach is narrower. When a Claude Code marketplace sets `"forceRemoveDeletedPlugins": true` in `marketplace.json`, the cleanup at session start uninstalls newly removed plugins at user scope. At project and local scope, it touches only the folder in which that session started. A plugin installed only through managed settings stays in place.

Users can see what was taken out: open `/plugin`, go to the **Installed** tab, and each uninstalled plugin appears under **Needs attention**.

On v2.1.348 or later, removed plugins also stay installed for users whose `github` or `git` marketplace source has a `path` other than `.claude-plugin/marketplace.json`.